The terminal login command of a self-hosted Claude Managed Agents server prints a single sign-on token if `-print-env` is added to it. Give the command one of two addresses: the `https://` address of the server, or a port forward to `127.0.0.1`. The printed token is what you assign to `ANTHROPIC_AUTH_TOKEN` before sending requests such as an agent pause. For a pause, the token has to be that of an administrator or of the agent's creator.